`service.name` = `claude-platform` is the filter that finds Claude API spans inside an observability platform. It applies to the OpenTelemetry spans that the API sends to a destination, meaning the OTLP endpoint configured for your organization. Use it after sending a Messages API request or starting a Managed Agents session in a workspace that the destination covers.